**How to move through the scripts and manifests of the Kubernetes hosting example**

This walkthrough covers the `kubernetes/` directory of the Claude Agent SDK hosting example in Anthropic's claude-cookbooks repository. Three scripts are at its top level.

1. **Run it locally.** `kind-quickstart.sh` performs a local end-to-end run on a kind cluster.

2. **Generate certificates.** When deploying to your own cluster, run the certificate script. It creates a self-signed CA (certificate authority) and a proxy certificate for the egress proxy, the component through which agent pods reach the Anthropic API.

```bash
./generate-certs.sh
```

3. **Apply the manifests.** The `manifests/` directory has five files: `namespace.yaml`, `redis.yaml`, `egress-proxy.yaml`, `network-policy.yaml` and `gateway.yaml`. That last file defines the gateway's ServiceAccount, RBAC rules, Deployment and Service. After the images are pushed and the namespace, secrets and ConfigMap exist, apply the files with your image registry (held in `$REG`) substituted:

```bash
for f in manifests/*.yaml; do
  sed "s|REGISTRY_URL|$REG|g" "$f" | kubectl apply -f -
done
```

4. **Plan for what is missing.** Applying everything still leaves you without durable session storage, gateway autoscaling or multi-region routing. The example provides none of the three.

5. **Tear down the local cluster.** The third script, `teardown.sh`, runs `kind delete cluster` and removes the `certs/` directory.

```bash
./teardown.sh        # kind delete cluster + remove certs/
```